Your team reviews Safety Cases, and your side of the exchange takes the form of Safety Case Responses. Add Safety Notices, and you have a group of records in which prompts and responses never appear. Enterprise Frontier Safeguards (EFS), which is in beta, labels this group Safety Correspondence. It is one of three categories of data that can be written to a bucket in your own cloud account through customer-owned storage, and the only one without prompts or responses.